Access Transparency, the record of Anthropic personnel access to covered data, is tied to Enterprise Frontier Safeguards (EFS, beta) on Claude Platform on AWS. Enabling EFS for a workspace enables Access Transparency there too, unless the workspace already has it. The feature depends on the Compliance API: with that API off, Access Transparency can't be activated, so Anthropic rejects the EFS save. Activation goes one way only, since you have no means of switching Access Transparency off afterward.